**`url` in an `http` or `sse` entry**

`url` is the HTTPS endpoint of a remote MCP server, and it is required in every `managedMcpServers` entry whose `transport` is `http` or `sse` in Claude Desktop on 3P (third-party). The value must be the server's final address. The app follows a redirect only when the redirect adds or drops a slash at the end.

```json
{ "name": "example", "transport": "sse", "url": "https://mcp.example.com/sse" }
```